A community library's lending assistant has a home-made deploy check that compares two addresses character by character and fails the build whenever they differ. It keeps raising false alarms, because Claude Managed Agents (beta) is more forgiving than an exact string match.

A vault credential authenticates an agent to an MCP server, and the platform pairs the two by comparing the credential's `mcp_server_url` with the agent's `mcp_servers[].url`. Both URLs are normalized first: the scheme and host are lowercased, and default ports and trailing slashes are stripped. So `https://Catalog.Example.org:443/mcp/` matches `https://catalog.example.org/mcp`.

The check should apply the same normalization and then flag what really breaks a match. A different path (`/v2/mcp`), a different subdomain (`api.catalog.example.org`) or a non-default port (`:8443`) prevents the credential from matching the server.